An owner login behind a plugin marketplace entry may stop resolving on GitHub after being deleted or renamed away, and the right response depends on its repositories. If they still resolve at a canonical successor location, which typically signals a publisher rebrand or transfer, the successor should be verified and the listing refreshed or re-pinned; this disposition is `verify-successor`. If no repository resolves either, the disposition is `review`, and the entries are what gets reviewed. Both fall under `owner_missing`, a class reported by the `owner-liveness-sweep` action in anthropics/claude-plugins-community.